**Offboarding someone who used Claude Desktop SSH sessions**

Offboarding a person from a Claude organization should end all of their sign-ins, among them any that Claude Desktop made for Claude Code on remote machines. Removing the member does that, and where to do it depends on what manages membership. If it's an identity provider working through SCIM, act there: deleting or deactivating the person works, and so does taking them out of all groups mapped to a role. Otherwise, remove them at claude.ai on the **Members** page in **Organization settings**.